The "Tool use with Claude" module of the Claude Academy course "Claude with Google Cloud's Vertex AI" teaches how to work with tools. Its earlier lessons cover tool functions, tool schemas, handling message blocks and sending tool results. It then turns to multi-turn conversations with tools and to using multiple tools. The closing lessons treat the batch tool, tools for structured data, the text edit tool and the web search tool.